**I keep two Claude Code sessions open in different repos, and my status line sometimes shows the other repo's branch. I cache git info in one fixed temp file. What did I do wrong?**

The fixed filename is the problem. Both sessions write to and read from the same file, so each can pick up the other's cached git state.

A cache filename for a Claude Code status line script has to meet two requirements together. It must stay the same across invocations within one session, so that a later run finds what an earlier run saved. It must also differ between sessions, so that concurrent sessions in different repositories keep their data apart. Your name satisfies only the first. Adding the `session_id` value from the JSON that Claude Code sends on stdin satisfies both:

```bash
CACHE_FILE="/tmp/statusline-git-cache-$SESSION_ID"
```